Adding a host to `allowedEgressHosts`, the egress allowlist of Claude Desktop on third-party (3P), has two effects in Code sessions. Pages that a user previews in Code, such as one from a local development server, can then load scripts, fonts, or data from that host. The agent's shell gains access to the same host, because the one list serves both the preview pane and the shell.